**Hi! Our admin moved everything to my new computer by copying folders, and my projects show up. Is there anything I have to do before I use them in Chat?**

Yes, you select each project's folders again. After a copy of Claude Desktop on third-party (3P) data to a new device, do this in every project that you use from Chat:

1. Click **Add** next to **Folder**.
2. Select **Choose a different folder**. If the menu shows **Choose a folder** instead, select that first.
3. Select the same folders that the project used before.
4. Start a new conversation in the project.

Repeat the steps for each project, and finish each time with the new conversation.